Payments and deploys are examples of risky steps, and tools that take such steps are where safe handling matters most when a Claude agent receives tool outcomes later in the conversation. Tools that return text you don't control need that handling too. Before building either kind on the Messages API with a supported model like Claude Sonnet 5.6, read Anthropic's guidance titled "Handle async tool output safely", which belongs to the async tools feature.